Whenever the login to its task tracker is rejected, a video-game translation agency's coordinator bot throws away the whole session and starts a new one, purely to get another login attempt. Each restart abandons a conversation in progress.

Claude Managed Agents already makes another attempt within the same session. The tracker is an MCP (Model Context Protocol) server authenticated by a vault credential, a secret that Anthropic stores and injects. When that credential is invalid, the session is still created and a `session.error` event describes the auth failure. Authentication is then retried the next time the session moves from `session.status_idle` to `session.status_running`.

The bot can drop the teardown step, surface the `session.error` to an operator and expect the retry at that transition. A new session remains necessary for attaching a different vault, because `vault_ids` is create-only.